**Filtering synthetic pictures out of a training dataset**

*I've scraped photos and want to drop the machine-made ones. Plan: ask Claude Opus 5.6 "real or generated?" for each and keep the real ones. Any prompt tips?*

Skip that plan; the obstacle isn't your wording. Claude models, including Claude Opus 5.6, cannot determine whether an image is AI-generated. Asked anyway, Claude might give you an answer that is incorrect, so generated images could stay in your dataset while real photos get thrown out.

Don't rely on Claude's vision to detect fake or synthetic images. You can still use it to interpret and analyze what each picture shows, reviewing those interpretations as you go.